**`pause_turn` and turn-scoped system messages**

`pause_turn` pauses an assistant turn in the Claude Messages API, and continuing from it adds no user message. A turn-scoped system message (`clear_at: "next_user_message"`, beta header `mid-conversation-system-clear-at-2026-08-21`) placed before that turn therefore still renders on the continuation. The same holds for a server-side tool loop. Only a `role: "user"` message clears it, never an assistant turn. Client-side tool loops differ, because each message of `tool_result` blocks is a user message. To keep a reminder visible there, append a new copy after every `tool_result` message.